**`"custom"`: the tool type for Managed Agents**

`"custom"` is the `type` value that declares a developer's own tool on an agent in Claude Managed Agents. Once the agent has the declaration, Claude's calls to that tool reach the application as `agent.custom_tool_use` events. The Messages API works another way: the definition travels in the `tools` parameter of the request, and the application sends each tool's result back as a `tool_result` block.